Claude Opus 3, Claude Opus 4 and Claude Opus 4.1 are retired on Anthropic-operated platforms such as the Claude API, so requests to them fail. Each followed its own schedule:

| Model | ID | Deprecated | Retired |
| --- | --- | --- | --- |
| Claude Opus 3 | `claude-3-opus-20240229` | June 30, 2025 | January 5, 2026 |
| Claude Opus 4 | `claude-opus-4-20250514` | April 14, 2026 | June 15, 2026 |
| Claude Opus 4.1 | `claude-opus-4-1-20250805` | June 5, 2026 | August 5, 2026 |

Anthropic recommends the same replacement for all three: `claude-opus-4-8`.